**How to create a solo agent with an advisor (Claude Managed Agents, Python SDK)**

This recipe builds an agent that does all its own work but can ask another model for guidance mid-turn. That consulted model is called the advisor. Managed Agents is in beta, and the SDK sets the `managed-agents-2026-04-01` header on `client.beta.agents.*` calls automatically.

```python
agent = client.beta.agents.create(
    name="Backend engineer",
    model="claude-sonnet-5-6",
    system="You implement backend features end to end.",
    multiagent={
        "type": "multiagent_20261001",
        "advisor": {"type": "enabled", "model": "claude-opus-5-6"},
        "subagents": {"type": "disabled"},
        "workflows": {"type": "disabled"},
    },
)
```

1. **Enable the advisor.** The `advisor` member of `multiagent` holds `type` and `model` and has no other fields.
2. **Turn off delegation explicitly.** In a `multiagent_20261001` block, `subagents` and `workflows` are on by default. Leaving them out keeps them enabled, so an agent meant to work alone disables both.
3. **Pick the advisor model.** Claude Opus 5.6 (`claude-opus-5-6`) is the default choice. It is a redacted advisor, which means the agent reads the advice on the server while your client receives `[{"type": "redacted"}]` in its place.
4. **Handle a 400 at save time.** The platform checks the pairing of agent model and advisor model when the agent is saved. The advisor has to clear a minimum capability bar, and the agent's model cannot be more capable than the advisor, although two equals may pair. A pairing that breaks these rules is rejected with a 400. The allowed combinations mirror the executor-advisor table of the Messages API advisor tool.